Rolling out a better prompting technique to every agent can be done by updating the central configuration, and a new tool can be integrated without refactoring the whole system, provided that the agent architecture is built from components. Anthropic makes this case for modular agents in its guide "Building effective AI agents." It says that such agents can scale organically and names LangGraph and Mastra as examples of frameworks on which this is particularly true.